Although Fatima has set her research institute's Claude organization to require approval for newcomers, several colleagues appeared in the member list overnight without her clicking anything, while one postdoc with a .ac.uk address is still waiting. All of them used the invite link, the shareable joining URL offered on Team and non-SSO Enterprise plans.

Members who join via invite link are added automatically, regardless of the organization's new member approval setting. Two exceptions exist. On some plans, people with a university email address (such as .edu or .ac.uk) follow that setting and may need admin approval first, which would account for the postdoc. And if the organization has reached its seat limit, requests from anyone using the link wait for an admin. When Fatima needs to review everyone beforehand, individual email invitations are the right tool.